The error code `registration_pending` tells a Claude Plugins API caller that an upload got partway: the files were stored, but the server did not finish registering the new version's skills with claude.ai. Registration is the step that makes those skills usable by members. The error arrives with a `503` status, and it can come only from an upload to a plugin that is not pinned (a plugin becomes pinned when `served_version_id` is set).